**How do I smoke-test a scheduled Claude Managed Agents deployment, and where do the output files end up?**

Trigger a manual run, which saves waiting for the first firing and doubles as the smoke test:

```
POST /v1/deployments/{id}/run
```

To fetch the results, take the latest `deployment_runs` entry and read its `session_id`. That ID gives you two things: the session's Console URL, and the artifacts through the Python SDK.

```python
files.list(scope_id=session_id)
```

The Console address is `https://platform.claude.com/workspaces/default/agents/sessions/{session.id}`, with `default` replaced by your workspace slug. Deployments are newer than the rest of Managed Agents, so verify that your installed SDK exposes `client.beta.deployment_runs` before relying on it.